**How to put a time limit on a Claude API task**

A limit on seconds has two parts. The task timeout is the stop, enforced by your code and unseen by the model. The elapsed time, displayed to the model during the task, is the signal. Use both: with only the timeout, a task that reaches it returns no answer, and with only the clock, nothing ends the wait when a call stalls.

1. **Collect durations from recorded tasks.** Identify how long healthy tasks take, and choose a timeout above that.
2. **Count what it would have cut.** Note how many recorded tasks exceed the candidate value, and how many of those reached a right answer.
3. **Look up the target model's handling of harness text.** The clock is text that your loop adds. Some Claude models may take such text for a prompt injection if it appears inside a tool result or immediately following one, so settle this before showing any clock.
4. **Show the clock without rewriting history.** Append the elapsed time after the newest user message and leave earlier content as it was sent, so the cached prefix still matches.
5. **Run the eval.** Time pressure can reduce quality, and a timeout that fires costs an answer, so compare scores on your graded tasks.
6. **Read the right statistic.** A timeout set above healthy task times seldom changes the median (p50) or p90. Its value shows in the worst case, which is where to judge it.